At five each morning, a scheduled task in the cloud gathers background reading for Maribel, who writes a newsletter about urban gardening. She is asleep at that hour. She wonders what happens if Claude asks her permission to open a web page and no one is there to reply.

Claude Code 2.1.340 improved cloud scheduled tasks for this case. If nobody answers when Claude asks to open a web page, it now searches for the page instead.

The fallback depends on two things: the task is a cloud scheduled task, and the request to open the page goes unanswered. On Maribel's early runs, an unanswered request therefore leads Claude to run a search for the page in place of opening it directly.